To encrypt an Anthropic workspace's stored data with a customer-managed encryption key (CMEK), an organization with CMEK enabled creates a key configuration through the External Keys API and references its ID in Terraform. The choice is permanent, because an attached key can be neither detached nor swapped for another. New key material comes from rotating the key on the organization's cloud KMS, which leaves the ID unchanged. In the public beta Anthropic Terraform provider, the write-once argument that carries this ID is `external_key_id` on `anthropic_beta_workspace`.